**Q: I wrote a delta handler to accumulate web search results from a Claude stream, and it collects nothing. Don't results trickle in like text does?**

They don't in Anthropic's example of a Messages API stream with web search on `claude-opus-5-6`. The results sit in a block of type `web_search_tool_result`, and the full set is already inside that block's `content_block_start` event. The very next event is `content_block_stop`, with no `content_block_delta` between the two. With the results array shortened, the pair looks like this:

```sse
event: content_block_start
data: {"type":"content_block_start","index":2,"content_block":{"type":"web_search_tool_result","tool_use_id":"srvtoolu_014hJH82Qum7Td6UV8gDXThB","content":[...]}}

event: content_block_stop
data: {"type":"content_block_stop","index":2}
```

Move your result handling to the start event and read `content_block.content` there. Text blocks and the search query are the parts of that stream that arrive as deltas.